A backend developer at a bicycle repair chain is adding a reply-drafting feature to a Go service. Her first version builds the HTTP request to Claude by hand and decodes the JSON into structs she wrote herself, and she is tired of maintaining them.

The Anthropic Go SDK (anthropic-sdk-go) covers this call with one typed method, `client.Messages.New`. It takes a `context.Context` and an `anthropic.MessageNewParams` value describing the request, sends POST /v1/messages, and returns `(*anthropic.Message, error)`. Her home-made response structs give way to `anthropic.Message`, and she checks the error before using the pointer.

```go
var params anthropic.MessageNewParams
// fill in params for the request

message, err := client.Messages.New(ctx, params)
if err != nil {
	return err
}
// message is *anthropic.Message
```

Here `client` is the SDK client and `ctx` is the service's request context.